Partway through a long stress run against her team's recipe-lookup MCP server, Hana sees her laptop struggling and wants to stop, but she worries about losing the numbers gathered so far. With the MCP Inspector CLI, those numbers survive. When a `--load` run (the mode that calls tools, resources or prompts repeatedly and concurrently) is interrupted by Ctrl+C, the CLI first prints the summary of the calls that completed and then exits `130`.

SIGTERM gets the same treatment, which matters when a script stops the process. In both cases the single JSON error line written to stderr has the `code` value `interrupted`. A wrapper script can therefore tell a stopped run (`130`) apart from one that breached a threshold or baseline (`10`) or completed with no breach (`0`).